**A new tool on a platform that can't define tools inline**

Some platforms serving Claude don't take `inline-tools-2026-09-15`, so a tool found mid-conversation can't be defined inside a system message there. It can still be added without invalidating preserved thinking. Put it last in `tools` and defer it, since a deferred tool added this way isn't a change for the prefix check:

```json
{
  "name": "get_weather",
  "description": "Get the current weather in a city.",
  "input_schema": {
    "type": "object",
    "properties": { "city": { "type": "string" } },
    "required": ["city"]
  },
  "defer_loading": true
}
```

Then a `tool_addition` block in a system message offers it by name. The beta header for this route is `mid-conversation-tool-changes-2026-07-01`.